**Which header does my Compliance key go in when I ask for a transparency log inclusion proof? Trying it for the event at position 41.**

Put the Compliance API key in `x-api-key`. The Access Transparency log (beta) uses the same key and scope as the Activity Feed. This request fetches the proof for position 41:

```bash
curl --fail-with-body -sS -G \
  "https://api.anthropic.com/v1/compliance/transparency_log/inclusion" \
  --data-urlencode "leaf_index=41" \
  -H "x-api-key: $ANTHROPIC_COMPLIANCE_ACCESS_KEY" \
  -H "anthropic-version: 2026-10-21"
```

The `-G` flag sends `leaf_index` as a query parameter on a GET request. For another event, replace 41 with the `transparency_log_leaf_index` that the Activity Feed served on it. A successful reply is a JSON object with `type`, `leaf_index`, `hashes` and `checkpoint`.